# How to prepare a Claude apps gateway rollout on Claude Code 2.1.316

These steps use features that Claude Code 2.1.316 added on October 31, 2026. Confirm the installed version with `claude --version` first.

1. **Tag prompts for a Bedrock guardrail.** An Amazon Bedrock guardrail's prompt attacks filter needs prompts wrapped in input tags. Set `guardrail.input_tagging` on the gateway's Bedrock upstream to add that wrapping. Choose the value `all_messages_and_system` if the system prompt should be tagged as well.

2. **Decide how policies combine.** If a developer can match several policies and all of them should count, use `managed.policy_mode: layered`. Otherwise only the first match applies. Order the list with care, because each matching policy is merged over the ones beneath it.

3. **Check the certificate setup.** Some servers use a private certificate authority (CA) that needs a system cross-certificate from a set that certify each other in a loop. For those servers, set `CLAUDE_CODE_DISABLE_LOOPED_CROSS_CERT_DROP` so that the looped cross-certificates are kept.

4. **Have VS Code users sign in from the chat panel.** This release added gateway sign-in there, so the onboarding instructions no longer need a terminal step.

5. **Update guidance for Team and Enterprise logins.** The release changed server-managed settings for these logins: settings fetched from Anthropic's API began to apply without an approval prompt, and a stored copy that fails verification is refused. Remove any instruction telling those users to expect and accept that prompt.